Settings, Plugins, MCPs, makebox, Authenticate: this is the path a Codex user follows to sign in to MakeBox. The sign-in comes after the plugin has been installed and is done a single time. The plugin in question is MakeBox for Etsy, which the Claude plugin marketplace on claude.com lists for Etsy sellers.